**Q: Yikes, my deployment's budget shows `"amount": "2500"` in USD. Did I set a $2,500 limit by accident?**

No, that limit is $25. In Claude Managed Agents (beta), a budget's amount is counted in cents, so `"2500"` equals $25 and `"500"` equals $5. A deployment's `budget` can be a limit, which the Claude API represents like this:

```json
"budget": {
  "type": "limit",
  "max_list_cost": {
    "amount": "2500",
    "currency": "USD"
  }
}
```

The `type` is `"limit"`, and `max_list_cost` pairs the amount with a currency. Notice the quotation marks: `amount` is a string and not a JSON number. To show dollars in a dashboard, parse the string and divide by 100.